# How to Change an Environment Variable Secret in an Anthropic Vault Credential

The `anthropic_beta_vault_credential` resource in the Anthropic Terraform provider manages a credential kept in a vault, and responses never include its sensitive fields. In the `auth.environment_variable` configuration, the secret lives in `secret_value_wo`, a sensitive, write-only string that is substituted into the agent's outbound requests. A write-only argument stays out of Terraform state and out of plan output.

This fragment, with placeholder values, shows the three arguments involved:

```terraform
auth = {
  environment_variable = {
    secret_name             = "EXAMPLE_SECRET"
    secret_value_wo         = "new-placeholder-secret"
    secret_value_wo_version = 2
  }
}
```

1. Confirm that Terraform is version 1.11 or later, which is needed to set a write-only argument.
2. Put the new secret in `secret_value_wo`.
3. Change `secret_value_wo_version` in the same edit. Because Terraform never stores the secret, it cannot tell that the value is different. The version can be any number, and it has to change whenever the secret changes.
4. Leave `secret_name`, the name of the environment variable, as it is. That name is immutable after creation, and editing it makes Terraform destroy the resource and re-create it.
5. Apply the configuration. The changed version sends the configured `secret_value_wo` to the API in place. The version number itself is not sent to the API.

The secret cannot be read back afterwards, since `secret_value_wo` is never returned in responses.